`anthropic-workspace-id` is a request header that carries a workspace ID on calls to the Claude API. With the Anthropic PHP SDK, it needs to be set when the API key is a personal or service account key that is scoped to the organization. API keys are not the only way to authenticate: Workload Identity Federation is also among the available options.